User profile settings in the Canopy build plan, part of Anthropic's archived repository anthropics/riv2025-long-horizon-coding-agent-demo, include preferences and data management for the JIRA-like Canopy app. Preferences cover the theme (Light, Dark or System), a default project auto-selected on login, whether the sidebar starts collapsed, whether issue detail opens as a panel or a modal, and date format; notifications are marked as future. Data management offers exporting all data as a JSON backup, importing data to restore from a backup, and clearing all data to reset the app.